Timber harvest contracts have their own vocabulary, and the forestry software company summarizing them with Claude has reached a plateau. Its developer has tested and reworked the prompt thoroughly, yet foresters still say the summaries read like they were written by an outsider to the trade.

Beyond standard prompt engineering, one advanced technique for better summaries is fine-tuning. Claude is trained on a custom dataset that lines up specifically with the company's legal summarization needs, in this case harvest contracts, and it adapts to that use case as a result.

The developer would collect inadequate summaries, build a dataset of the original contracts with corrected summaries, retrain the model on it, and keep adding examples where it underperforms. One condition shapes the plan from the start: fine-tuning Claude is currently available only through Amazon Bedrock.